Workspace Limited Developer should not be treated as a security control on Claude Platform. This workspace role limits what a member can do in the Claude Console interface, which helps keep them from seeing session content by accident. The limits do not extend to the API. Using an API key or `ant auth login`, a member with this role has the same access as a Workspace Developer.